**Replacing a "job accepted, check back later" trick**

To keep an architecture firm's assistant from stalling, a developer made the energy-modeling tool return a fake "job accepted" reply straight away, then added a second tool for the agent to poll. The workaround is fragile, and it exists only because an ordinary tool call holds up a Claude Managed Agents agent until the result arrives.

Async tools move the waiting elsewhere. The agent writes a short script that calls the tool, and the script waits for the result, so the conversation goes on while the tool runs. When the modeling finishes, the result goes to the script that made the call. The agent then reads the script's output.

Create the session with `async_tools` set to `{"type": "enabled"}`. The feature is in beta on select models and needs the header `managed-agents-2026-04-01`.